**Replacing repository files that didn't reach the server**

If copies of repository files from a Cowork project were left on your computer and you need them on your organization's server, there are two routes. Add the repository there when the server lists it under **GitHub** in projects; upload the needed files when it doesn't. Copies that did travel to the server earlier won't be refreshed, so remove them from the project if you add the same repository there: **Sync now** leaves them untouched. The setting for all this is Claude Desktop deployed by an organization with its own model provider and the GitHub connector.